**Loud and quiet effects of network and telemetry settings in self-hosted Claude Managed Agents upgrades**

Some upgrade problems stop the server, while others change behavior without an error.

| Setting | Versions | Loud effect | Quiet effect |
|---|---|---|---|
| `inference.headers` | 0.20.0, unlike 0.18.0 | The server doesn't start with a reserved or repeated name. | An underscore in a name is read as a hyphen. |
| `OTEL_LOGS_EXPORTER` | 0.20.0, ignored by 0.18.0 | The server doesn't start with a value other than `otlp`, `console`, or `none`. | With `otlp`, the server log goes to your OpenTelemetry collector. |
| `web_tools` deleted | Upgrades from 0.16.0 or earlier | The server refuses agents that name a web tool and leave it on. | Other agents lose the web tools with no error. |

The two header effects are linked. A name such as `x_api_key` becomes the reserved `x-api-key`, so you must delete it. Two names that differ only by `_` and `-` count as a repeat, so keep one.

The log variable matters because a leftover value had no effect on 0.18.0. On 0.20.0, `otlp` exports log lines that can identify people. Unset the variable unless exporting the server log is what you want.

Deleting every `web_tools` setting is the fix when an `anthropic-messages` model gateway rejects web tools, which can make the new release's model calls fail. A refused agent is easy to notice. An agent that loses web tools without an error is not, so identify those agents before you make the change.